**Troubleshooting: expected Office agents telemetry is missing from a custom OpenTelemetry collector**

Custom collectors are available to Claude Enterprise organizations and to direct-provider deployments (Amazon Bedrock, Google Vertex AI or a gateway). Several apparent gaps in the data are by design.

**No `office_agent.*` metrics arrive.** Metrics aren't sent to custom collectors. Look in the traces instead: whenever an internal product counter records a value, a span event (a timestamped marker) with the same name is added to the span that is active at that moment. The trace data therefore holds the equivalent of the metrics stream.

**No `file.upload` spans appear.** This CLIENT span, one per uploaded file and a child of the `agent.query` root span, exists only when users sign in with a Claude.ai account. File upload isn't offered on Bedrock, Vertex AI or gateway deployments, so those deployments never produce it.

**`sheet.cells_read`, `sheet.cells_written` and `sheet.cells_copied` are absent.** Check `agent.surface`. Only Excel (`sheet`) adds these attributes to `agent.tool_execution` spans. The `office_agent.cell_edit_collision_total` event also belongs to Excel, and it appears when a tool tries to write while the user is in the middle of editing a cell.

**Document-edit events are absent.** The edit funnel is specific to Word (`doc`). It follows the edit lifecycle through `office_agent.doc_edit_received_total`, `office_agent.doc_edit_parsed_total`, `office_agent.doc_edit_applied_total` and `office_agent.doc_proposed_edit_reviewed_total`.

**PowerPoint or Outlook spans look plain.** The `slide` and `mail` surfaces use the common schema and add no attributes or events of their own.